**Three messages, one count toward the limits**

A developer sends three messages while a script stays open the whole time, and the agent reads each of them. Provided that no stop intervenes, per-turn limits accumulate over all three and don't start over. The count ends when the last open script is gone or when a stop occurs. The three messages belong to a single turn, as async tools (beta) in Claude Managed Agents define it.